Lumin, an extension in the Claude marketplace, divides the handling of signature requests among three tools. The tool `send_signature_request_on_lumin` sends a request. A request can then be retrieved by its ID with `get_signature_request_on_lumin_by_id`, and it can be canceled by its ID with `cancel_signature_request_on_lumin_by_id`. Between them, the three tools cover sending, retrieving and canceling.